A small business owner can handle a new lead by forwarding the inquiry to Claude, which drafts a reply for the owner to send and tracks leads in a spreadsheet that serves as a CRM (customer relationship management system). The same lead handling also works through 15 connectors to outside tools: Apollo, Clay, Emergent, Gmail, Google Calendar, HubSpot, Intuit Mailchimp, Microsoft 365, monday.com, Notion, RingCentral, Salesforce, Trello, Zoho CRM, and Zoom. Both routes belong to `/speed-to-lead`, the inbound lead workflow in Anthropic's Claude for Small Business.